**Which file the Plugins card takes**

Three teams at a public library system send Helen, the tenant administrator, three different things: one skill for catalog descriptions, one package of commands, and a downloaded copy of a repository that publishes a whole set of add-ons. She suspects each needs its own upload route.

In Claude for Government, all three go through the **Plugins** card under **Settings > Config** in the admin portal. The card accepts a single `.zip` or `.skill` file. That file can be one skill, one plugin package (a package that changes how Claude works), or a marketplace archive, which holds several plugins. The downloaded ZIP of a repository that publishes a set of plugins counts as a marketplace archive. Helen clicks **Add plugins** and drops one file for each upload, and from the marketplace archive she selects which plugins to add.